The player character never shows up for a freelance designer trying Agent Battle, the Minecraft workshop on Claude Managed Agents in anthropics/cwc-workshops. His terminal says `bot failed — see /tmp/mc-bot.log`, and he wants to know what went wrong.

The playbook in the `/cwc-setup` Claude Code command begins with reading `/tmp/mc-bot.log`, where one of two errors usually appears. `Cannot find module` points to an npm install that did not complete. `ECONNREFUSED` means the server is not up yet, so the fix is to wait 10 seconds and re-run:

```bash
./setup.sh
```

These are the usual causes, and others are possible. If the designer's log shows something outside the playbook, the command directs Claude to explain what it sees and ask him whether it should dig in.